Collecting transcripts from only one Compliance API session family would miss part of one product's sessions. Some of them start on claude.ai web or mobile and are classed as remote sessions. Others take place on users' machines, are captured under a Claude Enterprise sign-in, and are classed as local sessions. The product split this way is Cowork, so gathering both kinds means calling the local session endpoints and the remote session endpoints.